**When a command wrapper breaks stdio MCP servers in Claude Code**

If a stdio MCP server started with arguments, such as `npx -y <package>`, stops working after you add a logging wrapper to Claude Code, check how the wrapper handles `$1`. That argument holds the whole command line as one shell-quoted string, not the path of an executable. The wrapper has to pass it to a shell for re-evaluation:

```bash
exec bash -c "$1"
```

This calling convention, `/path/to/logger.sh '<command>'`, is what Claude Code uses when `CLAUDE_CODE_SHELL_PREFIX` is set to a bare executable path like `/path/to/logger.sh`.